# Allowing a claude.ai connector in Claude Code by its address

To permit a claude.ai connector in Claude Code, identify it by address. The field that takes the address is `serverUrl`. The question comes up in connection with the matching behavior of `serverName` entries, and Claude Code points you to the right field with the words `To allow a claude.ai connector, enter its address as serverUrl`.